An ID beginning with `env_` identifies a Claude Managed Agents environment, the value that a session later receives as `environment_id`. To get a cloud environment with limited networking that still allows package managers and MCP servers, a TypeScript developer describes those settings inside `config`, gives the environment a name, and sends both to `client.beta.environments.create`.

```typescript
const config = {
  type: "cloud",
  networking: { type: "limited", allow_package_managers: true, allow_mcp_servers: true },
} as const;

const environment = await client.beta.environments.create({
  name: "my-dev-env",
  config,
});
```